**Troubleshooting: content seems to be missing from a Claude Haiku 5.5 extraction**

*Context.* This entry concerns the Python recipe "Using Haiku as a sub-agent" in the Claude Cookbook, where Claude Haiku 5.5 (`claude-haiku-5-5`) extracts data from Apple's quarterly statements and Claude Opus 5.5 answers a question about net sales. Two different kinds of gap show up in the recipe's sample output, and they call for different readings.

*First, locate the quarter.* The displayed results enclose each sub-agent's text in a tag such as `<info quarter="Q3">...</info>`, with `<info quarter="Q2">...</info>` coming next. The `quarter` attribute identifies which quarter's extraction has the gap.

*Symptom 1: a heading is followed by "Not reported in this document."* The Q3 FY2023 extraction has this phrase in two places: under the key contributors to changes in net sales, and under forward-looking commentary, product launches or guidance. The PDF lacked that material, and Haiku 5.5 said so instead of supplying content of its own. The gap lies in the input document.

*Symptom 2: the text stops partway through a sentence.* The same Q3 block closes with a prose Summary whose last words are these:

```
Gross margin expanded to 44.5% from 43.3% in the prior-year quarter. The nine-month year</info>
```

Here the extraction itself is incomplete. The closing tag is present all the same, so a closed `</info>` tag is no proof that the report inside is finished. Read the text immediately before the tag, particularly when a sub-agent's report is long, and treat an unfinished sentence as a sign that the output came back cut short.